Answering a customer's question can mean checking more than one place. The Customer Support plugin in the Claude marketplace handles this by researching customer questions across multiple sources. To have Claude look up an answer across their connected tools, users of the plugin run the command named `/research`.

```
/research
```